Agent memories in Claude Managed Agents can be kept together in a container that has a name and is scoped to one workspace. Once attached to a session, that container appears to the agent as a directory it can read and write. The Claude API, where retrieving the container is a beta operation, calls this resource a `memory_store`, or memory store.